Before starting a recurring task, an operator needs the right access or permissions, the required tools or systems, and any data or inputs. Afterward, the operator needs a way to confirm that the task completed successfully and a list of what to check. A runbook built with Anthropic's Operations plugin records both as checkbox lists, the first under Prerequisites and the second under Verification. The two lists are part of the output template of the `/runbook` skill.